**Our team lead says to just pick the most powerful Claude model for the ticket router and move on. Is raw capability the only thing that matters?**

No. Model selection for support ticket routing is a three-way trade-off among cost, accuracy, and response time, and capability speaks to only one of those. A router runs on every incoming ticket, so what each call costs and how long it takes count alongside how often the label is right.

Weigh the three factors against your own workload. Claude Haiku 5.5 (`claude-haiku-5-5`) is the fastest and most cost-effective current model and suits ticket routing. The larger Sonnet model becomes an option when the classification calls for deep subject matter expertise, many intent categories, or complex reasoning.